**Organization access to app tools**

App tools let Claude change what an MCP App shows while a user has it open, but not every organization or conversation has them, and the account used for testing may be one without. To check access, test a tool in Claude on the web. If Claude neither asks for approval nor runs the tool, rule out the known causes of Claude finding no tools in the view, such as requesting the change in the same message that opened the app. When none applies, the organization may lack access. The rest of the view still works there, so keep the app functional without app tools.